**160.79.104.0/21 and 160.79.104.0/23: same prefix, different jobs**

`160.79.104.0/21` is an Anthropic outbound range, a source of the requests Anthropic sends to your systems. `160.79.104.0/23` is an inbound range, a destination for your connections to the Claude API, Claude Console and claude.ai. The smaller block lies within the larger one by design. Admitting incoming requests from the `/21` doesn't permit outgoing connections to the `/23`, and allowing outgoing connections to the `/23` doesn't admit requests from the `/21`.